**`client.messages.create` for a programmatic continuation (Python)**

`client.messages.create` in the Python SDK sends the request that resumes paused code in programmatic tool calling on the Claude API. Here `original_user_message` is the first user turn and `assistant_message` is the paused assistant turn. The call passes the container ID, appends a user message with the `tool_result`, and repeats the original tools.

```python
client = anthropic.Anthropic()

response = client.messages.create(
    model="claude-opus-5-6",
    max_tokens=4096,
    container="container_xyz789",
    messages=[
        original_user_message,
        assistant_message,
        {
            "role": "user",
            "content": [
                {
                    "type": "tool_result",
                    "tool_use_id": "toolu_def456",
                    "content": '[{"customer_id": "C1", "revenue": 45000}]',
                }
            ],
        },
    ],
    tools=[
        {"type": "code_execution_20260120", "name": "code_execution"},
        {
            "name": "query_database",
            "description": "Execute a SQL query against the sales database. Returns a list of rows as JSON objects.",
            "input_schema": {
                "type": "object",
                "properties": {
                    "sql": {"type": "string", "description": "SQL query to execute"}
                },
                "required": ["sql"],
            },
            "allowed_callers": ["code_execution_20260120"],
        },
    ],
)
```